**The EFS eligibility list: how a platform uses it**

Anthropic's eligibility list is what a platform consults to check whether an end customer is eligible for Enterprise Frontier Safeguards (EFS). A platform, such as a company serving Claude through Amazon Bedrock, downloads the list to its own systems and looks for the end customer in it. A script for this task is available from the platform's Anthropic account team. When a customer does not appear on the list, the platform asks that same team.